**Decoded my STS token and can't spot `aws_account` at the top level**

*I want my Claude federation rule to check the AWS account or principal. Where are those values hiding?*

They're nested under a claim named `https://sts.amazonaws.com/`. In a token from AWS STS `GetWebIdentityToken`, that claim holds `aws_account`, `org_id`, `principal_id`, and whatever `request_tags` the caller passed when asking for the token.

To act on them, add a `condition` to the federation rule. It's written in Common Expression Language (CEL) and can match on those values, which gives finer access control than checking only the audience and the role ARN in `sub`. Note that `request_tags` are supplied by the caller, so they show up only if your workload passes them.